**Q: After we turned effort down, our Claude executor-plus-advisor agent scored worse than the cheap model does with no advisor at all. How is that possible?**

Look at the consult rate, which is the share of tasks on which the executor (the cheaper model running the loop) actually calls the frontier advisor model. It is the fragile variable in this design. Lowering effort can take a pairing from consulting on most tasks to consulting on almost none, and at that point the pairing scores below the executor running alone.

The advisor pattern pays only when the executor really consults and the capability gap between the two models is wide. Whenever you change effort, measure the consult rate alongside pass rate and cost per task, and revert the change if consultation collapses and accuracy falls.